An events company inherits an agent that books conference logistics. It passes jobs to a venue helper and a catering helper and asks a stronger model about tricky schedules. The new owner wants it to spin up a one-off helper for shuttle buses and to process fifty vendor quotes in the background, and it does neither.

Check `multiagent.type`. Claude Managed Agents (beta) accepts two values, `coordinator` and `multiagent_20261001`. Under either one, the agent can delegate to subagents you list and consult an advisor model. A `coordinator` agent stops there: it can't define subagents itself, and it can't start workflow runs, where a program the agent writes runs many agents in the background and combines their results.

For those two abilities, update the agent to `multiagent_20261001`. On Amazon Bedrock only `coordinator` is accepted, and advisor models are unavailable.